# Three traces: what the Anthropic PHP SDK does after a failed attempt

Each trace follows one `$client->messages->create(...)` call to the Claude API from a client with default settings. By default the SDK retries up to two times, which makes three attempts in all. The errors it retries are connection errors, timeouts, 408 Request Timeout, 409 Conflict, 429 Too Many Requests and 5xx server errors.

**Trace 1: rate limited, then accepted.** The first attempt returns 429 with a `retry-after` header. The SDK pauses for the time that the header gives and tries again. The second attempt succeeds, and the caller receives a message.

**Trace 2: the header overrules the status.** The first attempt returns 500, normally a retried status, but the response carries `x-should-retry: false`. This header holds `true` or `false` and takes priority over the status code, so the SDK makes no second attempt. The caller sees a subclass of `Anthropic\Core\Exceptions\APIException`, the base type thrown for 4xx and 5xx responses and for failures to connect.

**Trace 3: the network is down.** No response arrives, so there is no `retry-after` value to obey. The SDK separates its attempts with a short exponential backoff, meaning a wait that grows each time. After the third failure the application can look for the cause:

```php
use Anthropic\Core\Exceptions\APIConnectionException;

try {
    $message = $client->messages->create(
        maxTokens: 1024,
        messages: [['role' => 'user', 'content' => 'Hello, Claude']],
        model: \Anthropic\Messages\Model::CLAUDE_OPUS_5_6,
    );
} catch (APIConnectionException $e) {
    $cause = $e->getPrevious();
}
```

`$cause` is the underlying exception, or `null` when none exists.